# Payload Index: Which Field Answers Which Question

The session stream of a multiagent session in Claude Managed Agents (beta) reports on threads, the separate event streams in which the coordinator and its subagents run. This index starts from the question a client has and points to the event and field that settle it.

| Question | Event | Field |
|---|---|---|
| Does this new thread belong to a dynamic workflow run? | `session.thread_created` | `workflow_run_id` (the run's ID, or `null`) |
| Which thread just became active? | `session.thread_status_running` | `session_thread_id`, `agent_name` |
| Why did a thread stop? | `session.thread_status_idle` | `stop_reason` |
| Which thread is rescheduling after a retryable error? | `session.thread_status_rescheduled` | `session_thread_id`, `agent_name` |
| Which thread ended? | `session.thread_status_terminated` | `session_thread_id`, `agent_name` |
| Where did this thread's message go? | `agent.thread_message_sent` | `to_session_thread_id`, `to_agent_name` |
| Where did this message come from? | `agent.thread_message_received` | `from_session_thread_id`, `from_agent_name` |

**Creation.** Alongside `workflow_run_id`, the creation event identifies the thread with `session_thread_id` and `agent_name`.

**Idle.** The event covers a thread that awaits input and a thread paused at the session's shared budget. Its `stop_reason` matches the shape of `session.status_idle.stop_reason` and has to be read to tell these apart.

**Errors.** The event name separates the two kinds. A retryable error produces the rescheduled event, and an unrecoverable one produces the terminated event.

**Termination.** Seeing the terminated event does not establish that an error happened. Archiving a thread also produces it, and so does the end of an advisor consultation, where the advisor is a model that the primary thread consults mid-turn. These causes are examples rather than a complete list.

**Messages.** Both message events hold the message itself in `content`. The `to_` fields belong to an outgoing message from the thread being read, and the `from_` fields belong to one that reached it from another thread.